A solutions architect at a publishing house was drawing a diagram for a custom AI model project. She had two blanks to fill: where the company's training examples would sit, and whether the extra training would change how safely the model behaves. Anthropic answered both under the heading "Safe and secure" in its July 10, 2024 announcement on fine-tuning Claude 3 Haiku in Amazon Bedrock. Fine-tuning creates a customized version of the model from a customer's own data. On the first question, proprietary training data remains within the customer's AWS environment, so it belongs inside the AWS boundary on her diagram. On the second, Anthropic says its fine-tuning technique preserves the Claude 3 model family's low risk of harmful outputs. She recorded that second point as Anthropic's own claim about its technique.